About 5 calendar days is the rough window for a post-judgment motion to stay in a California unlawful detainer case, an emergency timeline tied to CCP § 918 and local rules. Roughly 10-14 calendar days after service is the window for the response in such a case after AB 2347; the actual count is in court days under CCP § 1167 and § 12a and needs confirming against the current rule. Both approximate figures, which are not computed deadlines, come from the California plausibility bands of Anthropic's legal-clinic plugin.